**Reusing a message builder for system context**

A helper function that already builds request bodies for user chat in Claude Managed Agents (beta) needs only a different `type` string to send system-level context. The outer object and its `events` array stay the same, because the two kinds of message share the SendEvents envelope. The chat version uses `user.message`, as below; the other uses `system.message`, which is limited to models that support it.

```json
{
  "events": [
    { "type": "user.message", "content": [{ "type": "text", "text": "Hello" }] }
  ]
}
```